**What exactly happened to Claude Haiku 3.5 on February 19, 2026?**

*My notes say February 19, 2026 is when `claude-3-5-haiku-20241022` was deprecated. So retirement came sometime later?*

Your notes have the stages shifted. February 19, 2026 is the day Claude Haiku 3.5 was retired on the Claude API. Its deprecation came earlier, on December 19, 2025, when Anthropic notified developers using the model. The mix-up is easy to make, because a different model, Claude Haiku 3, was deprecated on February 19, 2026.

For `claude-3-5-haiku-20241022`, the sequence is deprecation on December 19, 2025 and retirement on February 19, 2026, after which requests fail. Anthropic's recommended replacement is Claude Haiku 4.5, `claude-haiku-4-5-20251001`.